`error` and `api_error_status` took new values for one macOS failure in version 0.3.329 of the Claude Agent SDK for TypeScript. The failure is the macOS Keychain being unable to save a refreshed login. `error` became `invalid_request` where it had been `authentication_failed`, and `api_error_status` became `null` where it had been 401.